Claude Haiku 4.5 accepts the sampling parameters `temperature`, `top_p` and `top_k` when requests use Claude API version `2023-06-01`, and so do Claude Sonnet 4.6 and Claude Opus 4.6. Claude Opus 4.5 is in the same group for a limited time, since it retires on 2027-01-22. Acceptance by these models does not extend to API version `2026-10-21`, which rejects the three parameters everywhere. From the `anthropic` Python SDK 1.x, an ordinary call sends such a value through `extra_body`, for example `extra_body={"temperature": 0.2}`.